Before a team can have Claude scan its code for security vulnerabilities, it should check its plan, its seats and, in one case, its usage credits. The plan has to be an active Claude Enterprise plan, and each user's seat has to include Claude Code. Seat-based Enterprise plans carry one more condition, which is that usage credits are switched on. Those are the requirements for Claude Security, a beta feature.